Developers on the Claude API, on Claude Platform on AWS, or on Claude Models on Google Cloud (Anthropic managed) can use Claude Managed Agents workflow runs, in which the server executes an agent-written program that coordinates many agents. On each of those three platforms the availability level is beta. The beta header that goes with workflow runs is `managed-agents-2026-04-01`.